A product manager building a recipe app has two jobs for a model: tagging dishes quickly and planning a week of meals around many constraints. He asks whether the same model can think briefly on one and carefully on the other. On Claude Platform, the effort setting controls this. Anthropic's article "Reducing cost and improving performance with Claude Platform" says effort tells Claude "how hard to work." At low effort Claude generally reaches conclusions faster. At high effort it deliberates, verifies and explores alternatives before answering. The level changes both results and price: Claude Fable 5 scored 11.5% at low effort for $5.35 per task on FrontierCode Diamond, and 30.9% at max effort for $19.00 per task. Anthropic advises calibrating effort to the task by measuring performance across a sweep of levels.